After Ctrl+X in Claude Code's main chat input, a range of second keystrokes complete a default chord. With Control held, they are `ctrl+k`, `ctrl+e`, `ctrl+a`, `ctrl+s`, `ctrl+=`, `ctrl+-` and `ctrl+_`. Without a modifier, they are `enter`, `tab`, `=` and `-`. Version requirements apply to some: `ctrl+x enter` needs v2.1.247 or later, `ctrl+x ctrl+a` and `ctrl+x tab` need v2.1.260 or later, and `ctrl+x ctrl+s` needs v2.1.275 or later. These chords are defined in the keybinding context named `Chat`.